`multiagent` holds the multiagent orchestration configuration of a Managed Agents agent. It is null when the agent is single-threaded. Otherwise it is one of two objects, told apart by `type`: `"coordinator"`, a resolved coordinator topology with a concrete roster of agents, or `"multiagent_20261001"`, a configuration whose three members are each enabled or disabled on their own. The field is on the agent object returned by `POST /v1/agents` in the Claude API, which is in beta and needs the `managed-agents-2026-04-01` beta header.